**An error after a minute with the prompt open**

Hannah is testing an event seating planner that runs inside Claude. She clicks export, the confirmation prompt appears, and a colleague interrupts her. When she looks back, the planner has logged an error containing `Request timed out`. She suspects that Claude gives users only a minute to confirm.

The planner is an MCP App, an MCP server's interactive UI, and it saves files with `app.downloadFile` from `@modelcontextprotocol/ext-apps` 1.1.2 or later. The limit she hit belongs to the MCP Apps SDK, which stops waiting for a result after 60 seconds by default and rejects the promise with that message. Claude itself puts no time limit on the **Download file** dialog, which can stay open with a working **Download** button.

To extend the SDK's wait, Hannah passes `timeout` in milliseconds in the call's second argument, for example `{ timeout: 600_000 }`.